Before his marketing colleagues add a new tool to Claude, Dimitri, who looks after software at a furniture retailer, keeps a short record of which outside service each tool talks to. The team has asked for the Whatagraph Marketing plugin, and he needs the address to write down.

The plugin's page in the Claude marketplace answers this under "What's included". The first item there is a connector named Whatagraph, and the listing states that it connects to `mcp.whatagraph.com`. That host is the entry for Dimitri's record. The link makes sense given the plugin's purpose: its marketing playbooks, such as daily checks, pacing and weekly reports, work on the user's Whatagraph data, and Whatagraph is the service that the included connector reaches.